A psychology master's student has uploaded a paper and its data files to Claude.ai, and his draft message says only "are the stats okay?" He wants something he can check line by line.

An effective prompt for statistical verification names what Claude should extract, tells it to recompute from the real data, and sets a three-part format for each claim:

```
Go through the paper systematically and pull out every p-value, mean,
standard error, sample size, and test result they report. Then run each
analysis yourself using their actual data.

For each statistical claim, show me three things: what the paper states,
what you calculated from their data, and whether these match.
```

This puts each reported figure beside Claude's recalculated figure, so he can see claim by claim where the manuscript agrees with its data and where it does not.